A secondhand clothing marketplace has two jobs for Claude. Thousands of listings need a quick, cheap category label. Sellers also chat with a pricing helper that must reply promptly and still reason well. The code currently names Claude Haiku 4.5 (`claude-haiku-4-5-20251001`) and Claude Sonnet 5.5 (`claude-sonnet-5-5`).

Those are the previous Haiku and Sonnet models on the Claude API, and each has a successor. Claude Haiku 5.5 (`claude-haiku-5-5`) is meant for fast, cost-effective tasks, which matches the labeling. Claude Sonnet 5.6 (`claude-sonnet-5-6`) is meant for tasks that need both speed and intelligence, which matches the seller chat. The developer sets the `model` value of each Messages API request accordingly.

None of these four models requires 30-day data retention. That requirement applies to Claude Opus 5.6 and Claude Fable 5.2, though some organizations qualify to use those with zero data retention.